**Where do I switch off Computer access or Routines for one role?**

*Claude Enterprise. Both are on org-wide. Which custom roles get them, and how do I pull them from one role?*

When Computer access or Routines (the capability now labeled Scheduled tasks) is on for your organization, it's turned on in every custom role that includes Chat, Claude Code, Cowork, Chat and Cowork unified, or Claude in Chrome, which keeps those users' access unchanged. Roles whose Capability access is set to "All capabilities" or "All generally available" include both automatically.

To restrict either capability, edit the role, open its Capabilities tab, and turn it off under Remote sessions. Custom roles are additive, so a member still has the capability if another of their roles grants it.